# Cost monitoring with Claude Code's OpenTelemetry metrics

Claude Code can export metrics through OpenTelemetry (OTel), and the metric that describes spend is `claude_code.cost.usage`. It serves three purposes. It shows usage trends across teams or individuals, it reveals high-usage sessions that are worth optimizing, and it attributes spend to particular skills, plugins, or subagent types through the `skill.name`, `plugin.name`, and `agent.name` attributes. Its values are approximations and are not official billing data.

Metrics also feed alerts. The common ones to consider are cost spikes, unusual token consumption, and high session volume from specific users.

## Segmentation

Every Claude Code metric can be split by the standard attributes, the shared set that includes identifiers such as `session.id`. The `model` attribute is available on three metrics:

* `claude_code.token.usage`
* `claude_code.cost.usage`
* `claude_code.lines_of_code.count`

Cost, tokens, and lines of code can therefore be grouped by model directly.

## Commits by model

Commits, counted by `claude_code.commit.count`, need more work. A single session can span multiple models, so a per-model breakdown of commits can only be approximated. The method is to join the commit data against the token or cost metrics on `session.id`.

Before joining, filter the token or cost side to rows where `query_source` is `"main"`. Without that filter, auxiliary requests and subagent requests also take part in the join, and they attribute the session's commits to a model that didn't make them. Even with the filter in place, the result remains an estimate.